`inference_hooks_enabled` is a Boolean effective setting from the Compliance API endpoint `GET /v1/compliance/organizations/{organization_id}/settings`. It matches the admin setting "Allow for your organization", under "Inference hooks", and reports only whether Inference hooks are allowed for the organization. It does not say whether prompts are being inspected. That information comes from `inference_hooks_configuration`.